A storm has knocked out the connection at a mountain research station, where a technician is finishing an upgrade of the Claude client in a weather-log narrator. The code edits are done. What remains is the version line in the requirements, and she cannot look up which releases exist.

A range lets her proceed. When published versions of the `anthropic` Python SDK cannot be checked, the fallback specifier for 1.x is `>=1,<2`:

```
anthropic>=1,<2
```

The upper bound keeps out 2.x, which sends Claude API version `2026-10-21` and is a separate migration.

Nothing has confirmed this pin, so her upgrade report must list it as unverified. The usual check, `pip index versions anthropic`, can run once the link returns, showing whether a 1.x release is published and which one is newest.